After helping with several automation tasks, Dmitri wants two things from the Model Context Protocol (MCP) Infrastructure Working Group: to become a recognized member, and to see the group take on an area its charter does not cover. He assumes a single yes from a Lead would settle both.

The two requests follow different paths. Approval of an Infrastructure WG Member rests with Infrastructure WG Member sponsors, so his membership depends on them. Expanding the scope of the Infrastructure Working Group requires Core Maintainer approval, so the new area cannot be added by the group alone. Access is managed in the GitHub repository modelcontextprotocol/access, at https://github.com/modelcontextprotocol/access. The Leads' autonomous authority covers other matters, namely meeting logistics, scheduling and the group's priorities.